**Is the Claude API a flat subscription? We're in Europe, so I also assumed we'd pay in euros.**

Neither assumption holds. Claude API billing is based on your actual monthly usage, and all payments are in USD.

Both credit card and invoicing options are available. Standard accounts can use major credit cards, while enterprise customers can arrange invoicing and other payment methods. To buy credits or manage payment methods, use the Billing page in the Claude Console (`platform.claude.com/spending/billing`), where the minimum purchase is $5 USD. Since the bill follows consumption, keep an eye on usage tracking, which the Claude Console provides at https://platform.claude.com/.